**Q: $0.75 with cache-breaking changes versus $0.81 with none. How can breaking the cache be the cheaper run?**

Caching isn't what separates those two figures. They come from Anthropic's August 24, 2026 triage-agent test on Claude Sonnet 5. The $0.75 USD arm began at low effort, then switched to the default effort and added a tool on the first request after the first compaction (the summary of a long context). The $0.81 USD arm used the default effort throughout.

The cheaper arm benefited from its early low-effort requests, and two of the no-change sessions compacted a second time near the end. On prompt cache re-write costs, the two arms differed by under $0.01 USD.